**Q: People abbreviate QuickBooks Online as QBO, so I'd guess the TRES API's integratedApp value for it is QBO. Yes?**

No, the value is `QUICKBOOKS`. In the TRES API as used by the `tres-invoice-bill-matching` skill, part of the TRES Finance plugin for Claude Code, the `integratedApp` field names the connected application. The three supported ERP systems map as follows: Xero is `XERO`, QuickBooks Online is `QUICKBOOKS`, and NetSuite is `NETSUITE`. If values outside that list appear, the skill points to this introspection call, which confirms the enum:

```
introspect("IntegrationsQueryNode")
```